**Onboarding memo: why our Claude calls carry a `fallbacks` list**

Welcome to the team. You'll notice that our services have no loop for retrying refused requests. We rely on server-side fallback, a beta feature of the Claude Messages API: when a safety classifier declines a request, the API reruns it on another model and returns a single response. Our Python service makes this call:

```python
client = anthropic.Anthropic()

response = client.beta.messages.create(
    model="claude-opus-5-5",
    max_tokens=1024,
    fallbacks=[
        {"model": "claude-opus-5"},
        {"model": "claude-opus-4-8"},
    ],
    messages=[{"role": "user", "content": "Explain stack canaries."}],
    betas=["server-side-fallback-2026-07-01"],
)
```

Leave the `betas` line alone, since the beta must travel with every request. If you edit the list, remember that order matters (the API tries `claude-opus-5` first and stops at the first model that answers), that three entries is the ceiling, and that each entry must be a permitted fallback model of `claude-opus-5-5`. An entry may also change settings for its own attempt, `max_tokens` being one.

We name models because we tested them and want those specific ones to take over. Our prototype team sets `fallbacks="default"` instead, so it has no list to keep current. The API then picks Anthropic's recommended model for the refusal's category, and a category without a recommendation stays refused.

One of our batch scripts is written in a language with no SDK and sends individual Messages API calls over plain HTTP. It uses the same feature, because the retry takes place within the API call and needs no code on our side.